Starting a fresh test of the long-horizon coding agent built for AWS re:Invent 2025 begins with wiping what earlier runs left behind. One Makefile target empties S3, clears SSM and removes `agent-runtime`, the branch that holds the generated app. The quick start in CLAUDE.md of the archived riv2025-long-horizon-coding-agent-demo puts that target at step 1:

```bash
make reset
```